The Morningstar plugin is listed in the Claude plugin marketplace on claude.com, where it can be added to Claude. According to its listing, the plugin enables financial analysis using Morningstar's proprietary data and research. That data and research come through the Morningstar MCP server, the connection that the plugin relies on. The plugin's included skills cover tasks such as screening, summarizing and comparing funds.